**Does the audit record for a newly added MCP connector say whether it uses OAuth? Some of my records have no auth information at all.**

Sometimes it does. In the Compliance API feed (`GET /v1/compliance/activities`), the `mcp_server_created` activity, which records an MCP server being added to the organization, has an optional field named `auth_method_type`. It describes how the connector authenticates and takes one of four values: `no_auth`, `oauth`, `static_headers` or `unspecified`. The field is present only when the request that added the server declared an authentication method. If the request made no such declaration, the field is absent, which explains your records. Don't read a missing field as `no_auth`, because `no_auth` is an explicit value of its own.